# Where Bar-Tested Rules Split: A Comparison by Subject

A bar question can have one answer under the general or federal rule and another under a state's rule. The `bar-prep-questions` skill in the Law Student plugin of Anthropic's claude-for-legal repository names five areas where this commonly happens, and most of its illustrations come from California.

| Area | One side | The other side | Points of difference the skill names |
|---|---|---|---|
| Criminal law | Common law, and the Model Penal Code (MPC) | State codes, such as the CA Penal Code | Murder degrees, felony murder scope, consent defenses |
| Evidence | Federal Rules of Evidence (FRE) | State rules, such as the California Evidence Code | Hearsay exceptions, character, propensity in sex-offense cases, privileges |
| Civil procedure | Federal Rules of Civil Procedure (FRCP) | State rules, such as the California Code of Civil Procedure | 170.6 peremptory challenges, demurrers versus 12(b)(6), discovery scope |
| Professional responsibility | ABA Model Rules, tested on the MPRE | California Rules of Professional Conduct, tested by California | Confidentiality, conflicts, fees |
| Community property | Irrelevant on a pure Uniform Bar Exam (UBE) | Tested on state-specific essays in California | Whether the subject appears at all |

Criminal law is a three-way split, since common law, the MPC and a state code can each supply the rule. For evidence, the skill says that California's code diverges materially from the federal rules.

Community property differs in kind from the other rows, because the skill's point there concerns whether the subject is tested at all. It lists nine community property states: CA, TX, AZ, NV, NM, WA, ID, LA and WI. Of these, California is the one it identifies as testing the subject on state-specific essays.